`status` on a Claude Managed Agents (beta) session, spelled `Status` in the C# and Go SDKs, rolls up the activity of all agents. It reads `running` as soon as any one thread is `running`. A running workflow run can also keep it at `running` while none of the run's threads is working. It reads `idle` when no thread is working and a thread waits on your client.